An expense-app developer uploads receipts for an agent to read. A user reports that the wrong receipt was processed, and the developer wants to match what the session has mounted against the uploaded file he intended.

He calls List Session Resources (`GET /v1/sessions/{session_id}/resources`), a beta Managed Agents endpoint of the Claude API, and looks for entries whose `type` is `file`. The example response shows one:

```json
{
  "id": "sesrsc_011CZkZBJq5dWxk9fVLNcPht",
  "created_at": "2026-03-15T10:00:00Z",
  "file_id": "file_011CNha8iCJcU1wXNR6q4V8w",
  "mount_path": "/uploads/receipt.pdf",
  "type": "file",
  "updated_at": "2026-03-15T10:00:00Z"
}
```

Two fields answer his question. The `file_id` is the value to compare with his upload record, and it is separate from the resource's own `id`. The `mount_path` shows where the file is mounted, here `/uploads/receipt.pdf`.